Two engineers at a campsite-booking company disagree about a planned agent that will click through partner websites to confirm pitch availability. One already maintains a pool of desktops and wants the agent to work there. The other does not want to look after any machines for this job.

Both plans fit the computer use tool on the Claude API, in which Claude takes screenshots and issues mouse and keyboard commands. Among the Anthropic-provided tools, computer use is the one that can sit on either side. Self-hosted, it is a client-side tool and the developer runs the environment, which matches the first engineer's desktop pool. Anthropic-hosted, it is a server-side tool that runs on Anthropic infrastructure, which matches the second engineer's wish. The decision comes down to who runs the environment that Claude operates.